# Troubleshooting an MCP client on protocol version `2026-07-28`

These entries cover two problems that a Model Context Protocol (MCP) client can meet when talking to a server.

## The request fails with `UnsupportedProtocolVersionError`

**Cause.** Each request declares the version the client is speaking in the `io.modelcontextprotocol/protocolVersion` field of its `_meta` object. This server does not support that version, so it rejected the request.

**Fix.** Read the error, which lists the versions the server does support. Choose one that the client also supports and retry the request with it. To see the accepted versions ahead of time, send `server/discover` and read `supportedVersions` in the response.

## The server's tools changed, but no notification arrived

MCP servers can tell connected clients in real time that their tools have changed, for example after new functionality appears or an existing tool is modified. Two conditions are worth checking.

1. **The server's capability.** Look in the `server/discover` result for `"tools": {"listChanged": true}`. It means that the server supports tools and can honor a `toolsListChanged` filter.
2. **The client's subscription.** Change notifications are opt-in in this version, so being connected is not enough. The client has to open a long-lived `subscriptions/listen` stream that names the notification types it wants, here the `toolsListChanged` filter. The server delivers matching notifications on that stream.

With both in place, the client receives `notifications/tools/list_changed` when the tool list changes. The message is a JSON-RPC 2.0 notification, so the server expects no response to it and the client has nothing to send back.